**I saw that self-hosted Managed Agents get a carve-out for zero data retention. I figure the same carve-out makes memory stores HIPAA eligible?**

It doesn't. The exception you saw concerns zero data retention (ZDR) only: Claude Managed Agents memory stores aren't eligible for ZDR, except for self-hosted Managed Agents under Legacy ZDR. HIPAA is a separate status, and for memory stores, the beta feature that carries agent memory across sessions, it is "not eligible." The HIPAA ineligibility also reaches beyond memory, since it applies to all Managed Agents sub-features. The endpoints listed under this data handling status are `/v1/agents`, `/v1/sessions` and `/v1/environments`.